**Architecture review: an agent sandbox on Amazon Bedrock under CVP Specialized Access**

The team holds Specialized Access in Anthropic's Cyber Verification Program (CVP) and runs agentic security work through Amazon Bedrock. Four items in its proposal need changes.

**1. The agent host filters its own outbound traffic.** Wherever the model does offensive or agentic work, outbound traffic must be limited to an allow-list enforced off the host, and it must be logged. An on-host list is acceptable only for workstations used solely for interactive prompting, and only if the agentic work runs in a sandbox unable to change that list.

**2. The runner uses an IAM user's access key ID and secret access key.** These key pairs are not permitted. The exception is a short-term Bedrock API key that expires within 12 hours or the length of the Bedrock session, whichever is shorter. Switching clouds does not restore static secrets: Google Vertex bars downloaded service account JSON key files, and Microsoft Azure (Azure AI Foundry) bars API keys and exported service principal client secrets or certificates.

**3. An in-house token service issues 24-hour tokens and keeps its signing key in the repository.** Cut the lifetime to 12 hours or less. Issue to services only after a verified workload identity, and to people only after phishing-resistant multi-factor authentication. Leave no static credential on endpoints, in source code, or in shared stores, and move the signing key to a secrets manager or key management service with access logging.

**4. Laptops run endpoint detection and response in alert-only mode.** Devices must be customer-controlled and customer-managed, never personal, with automatic or regularly scheduled operating-system updates. Set the agent to block or prevent mode, or run application allow-listing or deny-listing in enforce mode. A managed virtual desktop or enclave meeting this standard qualifies too.